Should a résumé-feedback site raise its subscription fee after moving from Claude Opus 5.5 to Claude Fable 5.2? The owner starts from a typical day of 3 million input tokens and 500,000 output tokens.

Claude Opus 5.5 costs $4 USD per million input tokens and $20 USD per million output tokens, so that day comes to $12 plus $10, or $22. Claude Fable 5.2 costs $8 USD and $40 USD, so identical token counts come to $24 plus $20, or $44.

Prompt cache reads, meaning input served from a cached prompt, don't rise in this move: Claude Fable 5.2 and Claude Opus 5.5 both charge $0.20 USD per million tokens. That rate isn't universal, as Claude Mythos 5.1 charges $0.25 USD. Actual usage may also shift, because the default effort is `high` on Claude Fable 5.2 and `medium` on Claude Opus 5.5.